Tomasz looks after internal tooling at a game studio. His team added a plugin for Claude, and he suspects that people installed it but are not actually running it. He wants evidence on both points for a specific day.

Get Plugin Usage in the Claude platform's beta organization Analytics API covers both:

```
GET /v1/organizations/analytics/plugins
```

The endpoint returns per-plugin install and invocation usage for a given day. Because installs and invocations come from the same endpoint, Tomasz can look at his team's plugin and set how it was installed beside how it was invoked. The results are paginated, so with many plugins in the studio he may have to read more than one page to find the one he cares about. Each request covers one day, so checking a whole week means asking for each day in turn.